**Prompt review: asking Claude Fable 5.2 to show its reasoning**

A team is moving an agent to Claude Fable 5.2 on the Claude API. Its system prompt, carried over from an earlier model, contains this line:

```text
Before you answer, write out your internal reasoning in the response so we can see how you got there.
```

**Comment 1: remove this line.** Claude Fable 5.2 has safety classifiers that can decline a request, in which case the response has `stop_reason: "refusal"` and `stop_details.category` identifies the refusal category. One category, `reasoning_extraction`, is for requests that ask the model to reproduce its internal reasoning in the response text. The line above asks for exactly that.

**Comment 2: search beyond the system prompt.** The same instruction may live in a skill or in a tool description. Take it out of those places too.

**Comment 3: the goal has a supported route.** The team wants to see how the model reasoned. Set `display: "summarized"` and read the thinking blocks. The response text then needs no reasoning written into it.

**Comment 4: make this part of a wider read-through.** Once effort has been set and evaluated, the next migration step for Claude Fable 5.2 is to read everything carried over: system prompts, skills, agent files, memory files, notes, and harness text. Practices designed for earlier models should be removed or tested.

**Comment 5: ship the edit in new conversations only.** Resuming a stored conversation after changing `system` or `tools` can fail the prefix check on Claude Fable 5.2, and such a request gets a 400 error.